Archiving a classic project in Claude Cowork removes the project's metadata from the UI, but that metadata is not removed locally. Any related files or folders stored on the user's computer are not affected by the action. A Cowork project is a workspace that groups related tasks with their own files, context, instructions, and memory.